A business school student is writing a case study on startups whose product idea arrived before the technology could support it. He wants an example from AI software with a named turning point.

Cognition fits. The company built Devin, its autonomous AI software engineer, in early 2024. Its founding bet was that agents should run in the cloud for hours at a time. For the company's first year, the models weren't there yet.

Silas Alberti, Cognition's SVP of Research, said in a claude.com article dated July 10, 2026 that Claude Fable 5 makes the full version of that bet viable, and that some of it was already in the product. His evidence included tasks on which Claude Fable 5 worked eight hours straight. "A lot of these things we've always wanted to build at the company are now possible," he said.